**Which scope lets a Zoom integration read or create a user's own meetings?**

To fetch a user's own meetings, a Zoom integration needs `meeting:read` under user-level OAuth, or `meeting:read:admin` under Server-to-Server (S2S) OAuth. Creating a meeting for oneself takes `meeting:write` or `meeting:write:admin`, and getting one's own user info takes `user:read` or `user:read:admin`. In each pair the admin form is the user scope with `:admin` appended. These pairings come from `authorization-patterns.md`, a reference file of the partner-built `zoom-plugin` in the anthropics/knowledge-work-plugins repository on GitHub.